**Reusing MCP error codes instead of minting new ones**

An author of a future MCP proposal who needs to signal a missing entity, a denied permission, an exhausted quota, an unsupported option or a failing callback endpoint SHOULD reuse existing codes. One code can span a family of conditions because a typed `data` payload carries the detail. SEP-3415 (the Events extension proposal, created 2026-10-05) supplied five such codes, numbered `-32023` to `-32027` provisionally until acceptance, on the assumption that only `-32020` to `-32022` were taken by then. In order, they are `NotFound`, `Forbidden`, `ResourceExhausted`, `Unsupported` and `CallbackEndpointError`.